**How HTTP 529 and 429 map to TypeScript Agent SDK error values**

The API returns a 529 when the server is at capacity, and the TypeScript Agent SDK labels that status differently depending on where it shows up. If the 529 ends the turn, the assistant message's `error` field reads `'server_error'`. On an `api_retry` event, the same status is labelled `'overloaded'`. A 429 counted against your quota gets the label `'rate_limit'`. All three strings belong to the type `SDKAssistantMessageError`.

```typescript
if (message.type === "assistant" && message.error === "rate_limit") {
  console.log("429 against the quota");
}
```